Answering a webhook immediately with a 200 status and verifying the signature on every webhook are two habits that the partner-built Zoom plugin lists for Zoom Team Chat chatbots. Its `samples.md` file adds three more to the same list: try/catch error handling, a modular route structure, and environment variables for credentials. The sample that these five best practices are taken from is Zoom's chatbot-nodejs-quickstart.